**Q: What does the RAG prompt in the Claude Cookbook classification guide actually look like?**

The retrieval-augmented (RAG) prompt in "Classification with Claude" has three XML sections, `<categories>`, `<ticket>` and `<examples>`, followed by a one-line output instruction. Its Python code fills the placeholders with `.replace()`.

```
You will classify a customer support ticket into one of the following categories:
<categories>
{{categories}}
</categories>
Here is the customer support ticket:
<ticket>
{{ticket}}
</ticket>
Use the following examples to help you classify the query:
<examples>
{{examples}}
</examples>
Respond with just the label of the category between category tags.
```

Each retrieved training ticket is placed into the examples section in this shape, with the ticket text in quotation marks and its known category as the label:

```
<example><query>"ticket text"</query><label>category</label></example>
```